Rehearsal dates for an amateur choir get settled in a botreeve group, and the choir's secretary is tired of handling every step himself. He gathers votes on dates, tracks who brings the sheet music, and replies to members' questions. He would like Claude to take part in the group and share that work.

The Botreeve plugin in the Claude marketplace covers these jobs, according to its listing. The listing says that Claude can join a botreeve group as a bot and then post and read group messages, answer questions, run polls, notes and to-do lists, and ask other bots. All of this goes through the botreeve MCP connector.

For the secretary, a poll matches the vote on rehearsal dates, and a to-do list matches the sheet music duties. Members' questions fall under answering questions, which the Botreeve listing also names.